`managed-agents-2026-04-01` is the beta header for Claude Managed Agents. The feature has beta status on both of the platforms that support it: the Claude API and Claude Platform on AWS. That status extends to the observability side of Managed Agents, meaning the inspection of sessions in the Claude Console and the tracking of a session's token usage and list cost.